The measuring budget in a Claude API latency search, set in dollars and time, can pay for the whole plan or for a smaller plan that states what it leaves out. Once approved, the plan returns to the user only if it outgrows that approval, and then it shows what fits and what would be left out. If nobody is available to approve, the plan is cut to fit and the report says so.